**Why a session's start time moves between exports**

Two walks of the Compliance API's local session list (Claude Enterprise sessions run on users' machines) can show different start times for the same session. Retention expires each captured Claude API call separately, so the oldest surviving call changes, and the UTC value in `created_at` moves forward with it. The time of the most recent call, `updated_at`, is not altered by this aging. After the final call expires, the session disappears from results. The key for recognizing a session seen on an earlier walk is `id`.